**Q: Speed is nice, but I care whether the specs hold up. Is there a rework metric in the AI-native SDLC playbook, and do I need special tooling for it?**

There is one, and the Git log gives it directly. The lagging indicator for the requirements and design play in Claude Academy's AI-native SDLC playbook is requirements rework after build starts.

To compute it for a given change, find the first commit of `plan.md`, which marks the start of build for this measure. Then count the commits to `spec.md`, the requirements and design spec that Claude writes, that are dated after it. Both files must belong to the same change. For example, if `spec.md` was committed twice after the first `plan.md` commit, the count for that change is two.